An open-source maintainer is puzzled by a Claude Code cloud session. Its GitHub operations succeed, and so does an MCP connector she uses, yet a request to her project's benchmark server fails with a `403`. Since some traffic clearly gets out, she concludes that the server must be at fault.

That conclusion doesn't follow. A cloud session runs in a sandboxed VM whose outbound traffic through the session's network is filtered to the cloud environment's allowlist. GitHub operations and MCP connector traffic use separate channels, which is why they can keep working while other hosts are blocked.

Her next step is to compare the benchmark server's hostname with the environment's allowlist. An `x-deny-reason: host_not_allowed` header on the `403` would confirm the block, although not every blocked request's `403` includes it.